**Q: `examples` vs `metrics` in hillclimb state: what goes in each? And can `examples` hold only the failures?**

They answer two different questions, and both arrays are required in a hillclimb v2 `state.json`, the file that the report renderer consumes.

`examples` (`Example[]`) contains every row in the eval set. A list trimmed to the failing cases doesn't fit that definition, so include the passing rows too.

`metrics` (`Metric[]`) defines what each of those examples is graded on. Each metric has a required `id` and a `kind` of `"binary"`, `"float"` or `"judge"`. For an eval set of 200 rows graded on two criteria, `examples` has 200 entries and `metrics` has two.